**Claude Code policy for Linux hosts, custom images, and machines outside MDM**

Some machines aren't enrolled in MDM, some run Linux, and some start from an image the organization builds on its own. For those cases, drop the enforced settings into the operating system's system directory under the name `managed-settings.json`. Claude Code loads the policy on launch and picks it up again upon a file change. This approach is the file-based delivery mechanism for Claude Code managed settings.